# Review comments on a breakpoint plan for a museum guide built on Claude

The guide uses prompt caching on the Claude Messages API. A breakpoint is a `cache_control` mark on a block, telling the API where a reusable prefix ends. The author proposed these candidates:

1. The exhibit catalog, sent as a document in a user turn
2. A citation that points into the catalog
3. The thinking block from Claude's previous turn
4. A blank text block used as a divider
5. A visitor's photo of a painting

**Item 1: approved.** Documents and images in user turns are cacheable. So are tool definitions, `system` blocks, and text, tool use and tool result blocks in user and assistant turns, whether marked or cached automatically.

**Item 2: remove.** A citation is a sub-content block and can't be cached directly. Caching the top-level catalog document that it references is the supported route, and item 1 already does that.

**Item 3: remove.** A thinking block (Claude's reasoning) can't be cached directly with `cache_control`. It can still enter the cache alongside other content from earlier assistant turns, and it then counts as input tokens when read back.

**Item 4: remove.** Empty text blocks can't be cached.

**Item 5: approved, with a warning.** Each time an image is added or removed anywhere in the prompt, the messages cache is invalidated. Tools and system stay cached.

**On the author's worry about paying per mark.** Breakpoints carry no charge. The bill covers cache writes (25 percent above base input for the 5-minute TTL), cache reads (far cheaper than uncached input, at a model-specific price) and uncached tokens at the regular input price. More marks only give finer control over which sections cache independently, up to 4 breakpoints.